The report is the last step in the log-email example of the crm-autopilot skill from Anthropic's small-business plugin. It names the deal the email activity was logged to, quotes the summary, gives the timestamp, says no contact was created and ends with a reference to the deal in HubSpot. With the made-up sample data it reads:

> Logged email activity to Acme Q2 Expansion:
> *"Sarah confirmed 50 seats at USD 360/seat (USD 18K). Signed SOW coming Friday."*
> Timestamped yesterday 4:12pm. No contact created — Sarah was already on the deal.
> [HubSpot: Acme Q2 Expansion]